The pastry team at a bakery chain asks for a tweak: Claude should quote quantities in grams when it uses the production planning tools. The developer is about to edit the guidance that travels with those tools, forgetting that the bread and catering channels use them too.

Those tools form a Claude Tag Bundle, a named set of access with optional instructions for Claude in Slack. A Bundle has one instruction text, shared by every channel and workspace where it is attached. An edit made through the Claude Tag API (beta, Claude Enterprise organizations only) would change it for bread and catering as well as pastry.

If all three teams want grams, updating the Bundle is right, and the new text reaches only sessions that start after the update. If only pastry wants it, changing Claude Tag settings gives instructions to that one channel.